**The custom connector dialog for a tunneled server**

The custom connector option in claude.ai is how an Owner (Owner or Primary Owner) registers an MCP server behind a Claude Enterprise MCP tunnel. The standard steps are:

1. Open **Organization settings > Connectors** and click **Add** or **Add connector**.
2. Select the custom connector option, with type **Web** if the dialog asks.
3. Enter the URL, check or enter the name, and choose the authentication settings.
4. Click **Add**, leaving **Tunnel OAuth configuration** off.

Other steps may replace these when the OAuth authorization server is inside your network or its source-IP allowlist blocks Anthropic.